**Deciding whether the poller should stop each item**

Ask what your polling loop does with a claimed item in a self-hosted Claude Managed Agents environment (beta). If the loop calls `handle_item()` (TypeScript: `handleItem()`; Go: `HandleItem()`), or starts a sandbox and continues to the next item, something other than the SDK work poller is responsible for the stop signal, and the poller should not send one. Otherwise the default suits: the poller posts a stop once the loop body is done with the item. This choice is `auto_stop` (`autoStop`, `AutoStop`), true by default and disabled with `False`, `false` or Go's `param.NewOpt(false)`.